Weaker models get more parallel attempts and faster abstention, while stronger models get deeper verification and more presentation effort. The numbers follow that principle. Solver counts run 8 for Haiku, 4 for Sonnet and 3 for Opus. Verify passes are 3, 5, and 5 plus a full pattern sweep. Abstention comes after 2, 3 and 4 revise fails. Presentation is skipped for Haiku, done for Sonnet, and done in 2 drafts for Opus with the cleaner kept. These are the model tier defaults of Anthropic's math-olympiad skill, spelled out in `references/model_tier_defaults.md`.